Claude Security, Anthropic's vulnerability scanning product powered by Claude Mythos 5.1, shows three things for each finding: the vulnerability, why it matters, and a recommended patch. The patch is meant to maintain the structure and style of the existing code. Every patch requires human review and approval. Anthropic warns that "Claude can make mistakes," so proposed patches should always be reviewed before they are applied, especially for critical systems.